A systems administrator at a multinational manufacturer looks after Claude spending limits for a long list of groups, and checking each one by hand now eats most of her week. For Claude Enterprise organizations in this position, Anthropic offers the Admin API, which moves cost-control workflows into scripts so that controls scale with the organization.

Anthropic names three jobs that can be done at scale this way. Admins can automate reviews of increase requests, the requests users send when they want a higher limit. They can identify members who are close to their spend limit. They can also flag usage that is changing rapidly. She can write scripts against the Admin API for each of these and stop repeating the same checks group by group.